Fallback credit (beta `fallback-credit-2026-07-01`, Messages API only) is the discount for retrying a refused Claude request on another model, and how you obtain it follows from your setup. Code with its own retry logic redeems the fallback credit token directly. Server-side fallback and client-side fallback each apply the credit for you, so they fit when no custom logic is required. Requests that use Resumable Messages rely on the resumption token, which yields the same credit. A request with `resumption` turned on can't send `fallback_credit_token`.